**I put `installationPreference` on a plugin inside `marketplace.json`, and Claude Desktop seems to ignore it. Is that field even supported there?**

It is, but only from a trusted origin. Claude Desktop on 3P honors per-plugin preferences in `marketplace.json` when the marketplace is a `url` source served from the origin of your inference gateway or your bootstrap server. From there, individual plugins can install automatically with no pin. Served from any other origin, the file's preferences for its plugins are disregarded.

If you host the file elsewhere, move it to one of those two origins. Also keep the configuration entry's own `installationPreference` at `"available"`, and give each auto-installed plugin's archive a `sha256`.